`SLACK_BOT_TOKEN` and `SLACK_APP_TOKEN` hold the two Slack credentials of the Claude Cookbook's Python data analyst bot for Claude Managed Agents. The Bot User OAuth Token (`xoxb-...`) is copied from OAuth & Permissions. The App-Level Token (`xapp-...`) is generated under Basic Information → App-Level Tokens with the scope `connections:write`. The setup code loads `.env`, prompts for a missing token and saves it there. Never commit `.env` to version control.

```python
load_dotenv(override=True)
for key in ("SLACK_BOT_TOKEN", "SLACK_APP_TOKEN"):
    if not os.environ.get(key):
        os.environ[key] = getpass(f"{key}: ")
        set_key(".env", key, os.environ[key])
```